# Reference: The `/ai-inventory` Record Format

The ai-governance-legal plugin's `/ai-inventory` skill (GitHub repository anthropics/claude-for-legal) keeps its EU AI Act register in YAML, with one record per AI system under the `systems:` key.

## Fields

Identification uses `id`, `name`, `owner` and `description`. State is held in `status` and `eu_nexus`. Classification takes four fields: `role`, `role_basis`, `tier` and `tier_basis`. Obligations are tracked in `obligations_assessed` and `obligations_note`, review in `next_review` and `review_trigger`, and history in `created` and `updated`.

## Allowed values

| Field | Values |
|---|---|
| `status` | `planned`, `in_development`, `in_production`, `deprecated` |
| `role` | `provider`, `deployer`, `importer`, `distributor`, `authorized_rep`, `product_manufacturer` |
| `tier` | `prohibited`, `high_risk`, `limited`, `minimal`, `gpai`, `gpai_systemic` |

The `eu_nexus` field is true when a system is deployed or offered in the EU/EEA, or affects people there.

## The two GPAI tiers

GPAI stands for general-purpose AI. The skill describes it as a model that is trained on broad data at scale, is designed for generality, and can competently perform a wide range of distinct tasks. The variant with systemic risk applies in either of two cases: cumulative compute greater than 10^25 FLOPs, or designation by the Commission. Both descriptions carry a tag asking for verification against Article 51 and the surrounding provisions.

## What the inventory leaves out

Role, tier and the basis for each are stored, but a hardcoded role × tier → obligations table is deliberately absent. A question about a system's obligations is analyzed in conversation and tagged `[verify]`. Where a formal impact assessment is needed, Claude is told to route the user to `/ai-governance-legal:aia-generation`.